**Q: How can I check how much of my Claude plan's API credit is in my account and what date it runs out?**

Open the Billing page in the Claude Console at `platform.claude.com/spending/billing` and look at the **Promotional credits** section. API credits included with a Claude Max, Ultra, or Team plan are listed there with their amount and expiry date. The credits arrive in the Console organization that you linked to your plan, so that is the organization to check. It's also where you should make any requests that are meant to use the credits.